**"Propose the fix; never apply it silently"**

This sentence is the approval gate of the `data-consolidate` skill in Anthropic's Claude for Manufacturing plugin, which sorts unmatched records into eight mismatch classes. For every class, Claude is told to produce the correction rather than a count, as in the skill's example: "37 records match if the `Rev 2` suffix is stripped; apply?" Where a class has no automatic fix, Claude is to say so explicitly. Applying any fix needs an explicit yes. The skill describes a flagged mismatch with neither a proposed fix nor a stated reason as work handed back to the user, which it exists to stop.